**Polyglot shop: need one list of Anthropic SDK versions for Claude API 2026-10-21.**

Is it 2.0.0 across the board?

**Answer:** No, the numbers vary by language. These releases are the first to use API version `2026-10-21`:

| Tool or language | Package | Version |
|---|---|---|
| CLI | `ant` | 2.0.0 |
| Python | `anthropic` | 2.0.0 |
| TypeScript | `@anthropic-ai/sdk` | 1.0.0 |
| C# | `Anthropic` | 13.0.0 |
| Go | `github.com/anthropics/anthropic-sdk-go/v2` | 2.0.0 |
| Java | `com.anthropic:anthropic-java` | 3.0.0 |
| PHP | `anthropic-ai/sdk` | 1.0.0 |
| Ruby | `anthropic` gem | 2.0.0 |

Check your Amazon Bedrock usage before bumping anything. Code that calls a Claude model numbered 4.6 or lower on Bedrock should remain on the SDK version it has today, since Bedrock supports `2026-10-21` only for Claude 4.7 and later models.